**Q: Is there a general health check in Claude Code? And if there is, will it start changing my files on its own? That part makes me nervous.**

A: There is one, and it asks first. Run `/doctor` inside a Claude Code session for a setup checkup. It looks at:

- installation health
- invalid settings files
- unused extensions
- duplicate subagent names in the same directory
- checked-in `CLAUDE.md` content that Claude can derive from the codebase

The checkup proposes fixes and asks you before applying them. If you would rather have a purely read-only report, run `claude doctor` from your terminal, which prints installation and settings diagnostics without starting a session.